Switching settings deep into a long conversation can cost a Claude for Government user extra allowance, whether the switch is to another model or to another **Effort** level. Deciding on the model before the work begins avoids that cost. When the task is simple, the user can stretch the allowance by selecting a smaller model or lowering **Effort** in Claude Desktop's model picker.